Picture 300k words of text. Using the older estimate of about 750k words per 1M tokens, it comes to around 400k tokens. Using roughly 555k words (2.5M Unicode characters) per 1M tokens, it comes to around 540k tokens. The first estimate fits Claude models released before Claude Opus 4.7. The second fits the current tokenizer, which was introduced with Claude Opus 4.7.